An AI detection check runs ahead of the framework walk in the launch-review skill of the product-legal plugin, which Anthropic publishes in its claude-for-legal repository. Claude is told to look for AI in any form: a third-party model, an internally built model, an AI-powered vendor feature, automated scoring or classification, generative content, recommendations or predictions. The check applies even when the PRD (product requirements document) never uses the label "AI". The skill names "intelligent", "automated", "personalized", "generated" and "suggested" as tells.